**Q: I don't want our fleet to be among the first to get each Claude Desktop update. Is there a slower track for third-party deployments?**

There is. Version 3.1623.0 of Claude Desktop, released 2026-10-20, added a `releaseChannel` setting for third-party (3P) deployments. With the value `staggered`, devices update to releases that Anthropic marks after those releases have fully rolled out on the `stable` channel.

This comes with two trade-offs. Devices on `staggered` skip the releases in between the marked ones, so they jump from one marked version to the next. Fixes also reach them later than they reach devices on `stable`, which matters if you are waiting on a particular bug fix.